**Does a vault credential event in the Compliance API say which vault the credential lives in, or do I have to look that up separately?**

The vault is in the event. In `GET /v1/compliance/activities`, both `platform_vault_credential_created` and `platform_vault_credential_archived` carry `credential_id`, the credential concerned (such as "vcrd_01HX..."), and `vault_id`, the vault it belongs to (such as "vlt_01HX..."). Vaults are the Claude API platform's workspace-scoped containers for credentials that agents use to access external tools.

```json
{
  "type": "platform_vault_credential_archived",
  "credential_id": "vcrd_01HX...",
  "vault_id": "vlt_01HX..."
}
```

A `workspace_id` can also appear on either type, but it is optional and can be null, as the excerpt's omission shows, so don't rely on it being set.